**Q: I mostly follow crypto indices rather than single coins, and I like to read the headlines too. Does the CoinDesk connector for Claude have tools for either of those?**

It has tools for both. For indices, the CoinDesk Data & Indices Connector lists two: `fetch_index_tick` and `fetch_index_ohlcv`, where OHLCV is the standard abbreviation for open, high, low, close and volume. News is handled by a single tool, `fetch_news`. These are the two smallest groups in the connector's Claude marketplace listing, which also has larger sets of tools for spot markets, futures and options. The listing's description says that the connector gives access to regulated indices and benchmarks among its other data.